**Could marketing get Slides and Design while finance gets only Data? I'm setting up Claude artifacts for several departments.**

Yes, on Claude Enterprise plans, using custom roles. Templates are the starting points users pick when they create an artifact, and each template has its own capability, so one role can include Slides and Design while another includes Data. Each template must be on at the organization level first. Watch one pair of similar names: the Design capability covers starting artifacts from the Design template, while Claude Design [standalone] is a separate capability that gives access to the standalone app at claude.ai/design.